# Design Note: A Batch Tool for the Claude API

**Purpose.** A Claude Cookbook recipe published March 5, 2025 describes a "batch tool" for tool use on the Claude API. It is a meta-tool: it does no work of its own and exists only to wrap several invocations of your other tools. The client unpacks the wrapped invocations and executes them together. The aim is to make batching explicit and to discourage a back-and-forth in which tools are called one after another.

**Interface.** The tool is named `batch_tool`. Its input has one required field, an array called `invocations`, and each element names a tool and supplies that tool's arguments. Both element fields are required strings.

```python
batch_tool = {
    "name": "batch_tool",
    "description": "Invoke multiple other tool calls simultaneously",
    "input_schema": {
        "type": "object",
        "properties": {
            "invocations": {
                "type": "array",
                "description": "The tool calls to invoke",
                "items": {
                    "type": "object",
                    "properties": {
                        "name": {"type": "string", "description": "The name of the tool to invoke"},
                        "arguments": {"type": "string", "description": "The arguments to the tool"},
                    },
                    "required": ["name", "arguments"],
                },
            }
        },
        "required": ["invocations"],
    },
}
```

**Registration.** The batch tool joins the regular tools and does not take their place. With the Anthropic Python SDK, a call to `client.messages.create` passes `tools=[weather_tool, time_tool, batch_tool]` and `tool_choice={"type": "auto"}`, where the first two entries define the ordinary tools `get_weather` and `get_time`.

**Consequence for the client.** Since the ordinary tools remain available, a response can take two shapes. Claude may put the calls inside one `batch_tool` invocation, or it may call the underlying tools directly in parallel, as `claude-sonnet-5-5` did in the recipe's recorded run. Either shape delivers every call in one turn. The handler must accept both, unpacking a `batch_tool` invocation when one arrives and dispatching any other tool name in the normal way.